Yuki maintains a small Python server that gives an AI assistant a fixed pair of weather lookups. The set never changes while the server runs, and she does not want her server telling connected apps that it will announce updates it is never going to send.

In the Python Model Context Protocol (MCP) SDK, version 2.4.0 or higher, the `MCPServer` constructor takes a `subscriptions` argument for this. Passing `subscriptions=False` keeps the server from claiming to send list-change notifications:

```python
from mcp.server import MCPServer

mcp = MCPServer("weather", version="1.0.0", subscriptions=False)
```

The setting fits a server that never sends such notifications, like the MCP tutorial's weather server with its two tools, `get_alerts` and `get_forecast`. Yuki adds the argument so that what her server advertises matches what it actually does.